Six months without a sponsor is the threshold after which Core Maintainers may close the pull request of a Model Context Protocol (MCP) proposal. A sponsor is the Core Maintainer or Maintainer who champions an SEP during review. When Core Maintainers choose to close an unsponsored proposal this way, they mark the SEP as `dormant`, a terminal state described in SEP-1850, the PR-Based SEP Workflow accepted on 2025-11-28.